Adding a User to an RBAC Group through the Claude API means naming both the group and the User, and the two IDs go in different places. The group's ID belongs in the URL, between `rbac_groups/` and `/members`, as the string path parameter `rbac_group_id`. The User's ID belongs in the JSON body, as in `{"user_id": "user_01WxYzAbCdEfGhJkMnPqRsTu"}`, where `user_id` is also a string. These are the inputs of Add RBAC Group Member, a beta endpoint restricted to Claude Enterprise organizations.